**Project's finished, and its documents are still in Claude's Files API. What does removing them involve in TypeScript, and will I be charged for it?**

Removing a file takes one call with its ID, and deleting is free:

```typescript
import Anthropic from "@anthropic-ai/sdk";

const client = new Anthropic();

await client.files.delete("file_011CNha8iCJcU1wXNR6q4V8w");
```

Repeat it for each document you no longer need. A file that you don't delete persists, unless it was uploaded with the optional expiry set through `expires_in_seconds`. Expiry isn't a guaranteed-deletion control, so read the File expiration documentation for the Files API before relying on it for data handling. The call uses `client.files` with no beta header on SDK 0.119.0 or later, and the Files API isn't on Amazon Bedrock or Google Vertex AI.